**I'm building a small admin tool in Go. One screen shows our Managed Agents environments and another shows a single environment's details. Which SDK calls back those?**

Both are under `client.Beta.Environments` in the Anthropic Go SDK, as part of the beta namespace. `List` serves the overview screen and needs only a context and its params struct. `Get` serves the detail screen and also takes the environment's ID, a string that begins with `env_`.

```go
environments, err := client.Beta.Environments.List(ctx, anthropic.BetaEnvironmentListParams{})
if err != nil {
    panic(err)
}

env, err := client.Beta.Environments.Get(ctx, environment.ID, anthropic.BetaEnvironmentGetParams{})
if err != nil {
    panic(err)
}
```

Each method has its own params type, `BetaEnvironmentListParams` for the listing and `BetaEnvironmentGetParams` for the single lookup, and both can be passed empty as shown.